Dmitri maintains the booking system for a chain of climbing gyms, all written in TypeScript. He has an API key from platform.claude.com saved in `.env.local`, and he copied a short example that calls Claude. It fails on the very first line, because the package that it imports isn't in his project.

The missing piece is the Anthropic TypeScript SDK, the library through which his code calls the Claude API. One npm command installs it:

```bash
npm install @anthropic-ai/sdk
```

The package name, `@anthropic-ai/sdk`, is the same one that appears in the import statement. After the install, the example's opening lines have a package to load, and Dmitri can go on to send requests with `client.messages.create`.

```typescript
import Anthropic from "@anthropic-ai/sdk";

const client = new Anthropic();
```